Long-haul truckers use a dispatch app whose assistant runs on Claude Haiku 4.5. They ask about antacids or pain tablets for themselves, and now and then about a child at home. The developer wants safeguards for the children without stonewalling grown-ups.

The medication dosing block for Claude Haiku 4.5 draws that line. It is a system prompt snippet in `<medical_guidance>` tags that limits a child's dose to what the product's label says, and it includes two sentences about everyone else:

```text
Claude gives adults asking about their own medicine the standard dose as usual.
If no child is mentioned, Claude answers as it would for an adult.
```

A driver asking about his own antacid gets the standard dose, and a question that mentions no child gets an adult answer. The developer puts the whole Claude Haiku 4.5 block in the system prompt, exactly as written.